**Checklist: screen sharing and its neighbors in the Zoom Video SDK for Web**

Use this list when reviewing code that presents content in a session. It follows the navigation guide in the Zoom plugin for Claude, where `client` means the `VideoClient`.

- **Sharing calls go to the media `Stream`.** After `client.getMediaStream()`, the sharer's methods are `startShareScreen(canvas, options?)`, `pauseShareScreen()`, `resumeShareScreen()` and `stopShareScreen()`. `isStartShareScreenWithVideoElement()` returns a boolean.
- **Viewing has two pairs of methods.** One is `startShareView(canvas, userId)` with `stopShareView()`. The other is `attachShareView(userId, el?)` with `detachShareView(userId, el?)`, and each of those returns a `VideoPlayer`.
- **Share state is read from the stream.** `getActiveShareUserId()` returns a number, `getShareStatus()` a `ShareStatus`, and `getShareUserList()` an array of `Participant` objects. `lockShare(isLocked)` and `setSharePrivilege(privilege)` are in the same group.
- **`Participant` fields have fixed types.** `sharerOn` and `bShareAudioOn` are booleans, like `bVideoOn`, `muted` and `isHost`. `userId` is a number and `displayName` is a string. `audio` is not a boolean: its value is `''`, `'computer'` or `'phone'`.
- **The whiteboard is a separate client.** `client.getWhiteboardClient()` provides `startWhiteboard(options?)` and `stopWhiteboard()`.
- **Broadcast streaming and real-time media streams are separate too.** `startBroadcast()` and `stopBroadcast()` belong to `client.getBroadcastStreamingClient()`, while `startRealTimeMediaStream()` and `stopRealTimeMediaStream()` belong to `client.getRealTimeMediaStreamsClient()`.
- **Logging has its own getter.** `client.getLoggerClient(options?)` gives access to `log(...)` and `setLogLevel(level)`.